Hana supports a university research group with a mix of Windows laptops and Macs. Several people report failed work-account sign-ins in Claude Desktop on 3P, and she has been asking each of them to photograph the error on screen. She wants the record kept by the sign-in component itself.

These sign-ins go through the OS identity broker, the operating system's own Microsoft Entra sign-in component. The broker writes its diagnostic log outside the Claude Desktop app, so Hana looks in a system tool on each platform.

On Windows, the broker is Web Account Manager (WAM), and its events are in Event Viewer under **Applications and Services Logs → Microsoft → Windows → AAD → Operational**.

On macOS, Intune Company Portal writes to the unified log, which she reads in Terminal:

```
log show --predicate 'subsystem == "com.microsoft.CompanyPortalMac"' --last 1h
```